**Q: We run Claude through several clouds. Can I count on extended thinking (the `budget_tokens` setting) working identically everywhere?**

Not quite, because the model list differs by platform. Extended thinking, a deprecated way to set a fixed thinking budget, covers `claude-mythos-preview`, `claude-haiku-4-5-20251001`, `claude-opus-4-5-20251101`, `claude-opus-4-6` and `claude-sonnet-4-6`, and it is marked deprecated on the last two. The Claude API offers all five. Amazon Bedrock and Microsoft Foundry hosted on Azure offer Claude Haiku 4.5 only. Amazon Bedrock (bedrock-runtime), Claude Platform on AWS, Claude Models on Google Cloud (both Anthropic managed and Google managed) and Microsoft Foundry hosted on Anthropic offer Claude Opus 4.5 and Claude Haiku 4.5, plus Claude Opus 4.6 and Claude Sonnet 4.6 as deprecated.